**Setting rules that Claude Tag applies in every thread**

Teams using Claude Tag often need certain things to stay constant from thread to thread: why the channel exists, which messages Claude should act on untagged, when it should reply at all, and how long and in what tone. The same goes for the sources Claude answers from, the place it files things, and the person it escalates to. Rules of this standing kind belong in the channel instructions, which a person writes deliberately and Claude reads in each new thread.